**Every rubric review turns into "did you think about tone?" and "what about length?" How do I get ahead of that?** This is for the eval of a Claude app our team maintains.

Show your work in the proposal. Present two lists: the criteria you're including, and the criteria you considered and left out. Each rejected item gets one line explaining why it was dropped.

That changes what the reviewer has to do. Without the second list, they're left wondering whether a missing criterion ever crossed your mind. With it, they can see that you weighed the idea, read your reason, and pull the criterion back into the rubric if they disagree.